The `.env` file in the Claude Cookbooks repository holds a contributor's Claude API key. It is created by copying the provided `.env.example` file and then editing the copy to add the key. Notebooks in the repository should read API keys from environment variables, as the contributing guide's Python example shows with `ANTHROPIC_API_KEY`.

```bash
cp .env.example .env
# Edit .env and add your Claude API key
```

```python
import os
api_key = os.environ.get("ANTHROPIC_API_KEY")
```